**Reading all message batches asynchronously in Java**

To go through every Claude API message batch asynchronously, Java code takes two steps in the Anthropic Java SDK. It calls `list()` on the asynchronous client and gets a future that resolves to a `BatchListPageAsync`. It then subscribes to that page's items inside `thenAccept`:

```java
CompletableFuture<BatchListPageAsync> pageFuture =
    client.async().messages().batches().list();

pageFuture.thenAccept(page ->
    page.autoPager().subscribe(batch -> System.out.println(batch)));
```

`subscribe` is available because `autoPager()` on the asynchronous page returns an `AsyncStreamResponse`.